**Q: Converter's written. What happens next in the healthcare fraud-detection skill's claims loading?**

Step 5, "Load + validate," in the LOAD-CLAIMS.md guide of the fraud-detection skill in Anthropic's anthropics/healthcare repository. The guide has Claude do three things in order. It runs the converter, the `ingest.sql` script (or `.js` for X12/FHIR sources) that fills the canonical tables from the payer's data. Next it runs the payer's validation script:

```
~/.claude/data/healthcare/fraud-detection/ingest/<payer>/validate.sql
```

Finally, it reports the counts and any validation failures. The script covers row counts, null rates, format checks and a referential check. Step 6, the hand-off of the database path to the main skill, follows.